**Is looping over each plugin the only way to make a whole marketplace available across the company?**

One call to the Claude Enterprise Plugins API handles it for an organization-owned marketplace. `POST /v1/organizations/plugin_marketplaces/{marketplace_id}` sets the marketplace's default installation setting, using a key with `write:plugins`. In the Python SDK:

```python
client = anthropic.Anthropic()

marketplace = client.organization.plugin_marketplaces.update(
    "marketplace_01Lp8uM5qS1yG6tV3aW4kQ7r",
    default_installation_preference="available",
)
```

`default_installation_preference` is required, and no other field can be updated here. Every plugin in the marketplace that lacks its own organization-wide setting then reports this value as its `organization_installation_preference`, and plugins added later do the same. A plugin that has its own organization-wide setting is not covered by the default.